**Q: The agent in the claude-quickstarts self-hosted Docker demo hard-codes a toolset. That's just boilerplate, and I can leave it on the server default, right?**

No, the pin is needed. The agent file `agents/sandbox-demo.md` sets:

```yaml
tools: [{type: agent_toolset_20260401}]
```

That is the toolset served by `ant beta:worker run`, the worker process running in each per-session container on your hardware. A server-default toolset includes tools that the worker does not own, and the session stalls on them. Pinning `agent_toolset_20260401` keeps the agent's toolset matched to what the container serves, which is `bash`, `read`, `write`, `edit`, `glob` and `grep`.